**Q: If marketing-planner in the ActiveCampaign plugin for Claude builds me a quarterly calendar, will it also launch the campaigns?**

No. The marketing-planner component is read-only: it produces plans but does not execute them. What it creates are multi-step marketing plans, including 30/60/90-day plans, quarterly calendars and launch plans, and these are grounded in real ActiveCampaign account data. The plugin's listing puts the limit in one line: "Read-only — produces plans, doesn't execute." A quarterly calendar from marketing-planner is therefore a plan informed by the account's data, and launching the campaigns in it falls outside what this component does.